**Taking a screenshot every time a check is signed off**

Whenever he signs off a security check, the developer of an e-book reader app screenshots what the check showed at that moment, in case the reading changes later.

Security posture attestations, made on the Security posture page in claude.ai, sometimes capture this already. An attestation records how an organization stands on a security control, and Anthropic stores its structured details as fields. In some cases those fields include a copy of the current value of an automatic or information-only control, taken when the person attested.

Two limits matter for his habit. The copy is included only in some cases, so he cannot count on it for every attestation. It also belongs to the fields, which are replaced when someone attests to that control again, unless the save is refused.